A wedding planner asks an AI model for a vendor email, then spends four more messages explaining what she actually meant. She wonders whether there is a skill that would have saved those rounds. Anthropic's article "Best practices for prompt engineering for 2026" names it: prompt engineering, which it defines as the craft of structuring instructions to get better outputs from AI models.

In the article's account, the craft covers how a person phrases queries, specifies style, provides context and guides the model's behavior toward a goal. It says a poorly structured prompt might require multiple back-and-forth exchanges to clarify intent, while a well-engineered prompt gets there in one shot. For the planner, that means putting her clarifications into the first message: who the vendor is, what tone she wants, and what the email needs to accomplish.